Keeping existing business steps intact while adding newer patterns is the point of an illustrative claims migration from C to Java. The C program's `main` includes these calls:

```c
    validate_claim (&claim);
    calculate_payout (&claim);
    update_status (&claim);
```

In Java they carry over, in the same order, as `validateClaim(claim);`, `calculatePayout(claim);` and `updateClaimStatus(claim);`. New to the Java side are `publishClaimEvent(claim);`, which publishes a claim event, and `return claimRepository.save(claim);`, which stores the claim via a repository. All five Java statements belong to the `processClaim` method in Anthropic's Code Modernization Playbook.